Grant season leaves a small arts foundation with hundreds of PDF applications, and its one developer wants Claude to summarize them all from a single submission. He needs to know how to lay that submission out in Python.

The Message Batches API handles many requests in one call. In the Python SDK, he passes a `requests` list to `client.messages.batches.create`. Every entry has two keys: `custom_id`, a label such as `"my-first-request"`, and `params`, an object that holds `model`, `max_tokens` and `messages`. Here `pdf_data` is one application encoded as base64:

```python
import anthropic

client = anthropic.Anthropic()
message_batch = client.messages.batches.create(
    requests=[
        {
            "custom_id": "my-first-request",
            "params": {
                "model": "claude-opus-5-6",
                "max_tokens": 1024,
                "messages": [
                    {
                        "role": "user",
                        "content": [
                            {
                                "type": "document",
                                "source": {
                                    "type": "base64",
                                    "media_type": "application/pdf",
                                    "data": pdf_data,
                                },
                            },
                            {"type": "text", "text": "Summarize this application."},
                        ],
                    }
                ],
            },
        },
    ]
)
```

Each further application adds another entry. The batch is processed asynchronously.